Three sentences is the limit for a paragraph, roughly 15 words for a bullet, and about half a page for continuous prose before a section has to be restructured. The aim is lesson documents that are clear, brief and easy to skim. Bullets carry a single idea as a fragment, with no clauses strung together by semicolons. No instruction appears in two places, and headings take sentence case. These limits are the brevity requirements in the output contract of Anthropic's `k12-lesson-plan-creation` skill.